A beekeeping-advice app is about to let apiary co-ops pay for their own Claude usage, and its developer is stuck on one line of the signup screen. Co-op treasurers will ask what the app can put on their Anthropic bill.

The app uses Linked billing, part of Claude Platform OAuth, which is in beta. A co-op approves the app once, and the app's back end can then bill Claude API requests to the co-op's Claude organization. Before real customers link, the product should tell them what it bills them for. The answer is narrow: only the Claude usage that the customer and the customer's own users cause in the product. For a co-op, that means the hive questions its staff and members ask inside the app. The developer puts that statement on the screen where the treasurer will read it before approving.